**My remote MCP server used to see a trace header from Claude Code. It vanished after we routed Claude Code through a proxy. Why?**

The change comes from `ANTHROPIC_BASE_URL`. When Claude Code's beta tracing is active, it adds the W3C `traceparent` header to MCP (Model Context Protocol) requests over `http` or `sse`, but by default only when `ANTHROPIC_BASE_URL` is unset or points at the Anthropic API. Pointing that variable at a proxy turns the default propagation off, including for MCP traffic.

If your proxy accepts headers it doesn't recognize, set `CLAUDE_CODE_PROPAGATE_TRACEPARENT=1`. Claude Code then passes trace context to `http` and `sse` MCP requests again, along with model requests and local commands.